**Seeing a Plugin's versions from newest to oldest**

To find out which versions exist for a Plugin, a caller of the Claude API sends a GET request to that Plugin's `versions` path under the organization endpoints. The ordering is newest first: recent versions appear ahead of earlier ones. The request takes this form, with the Plugin filled in for `{plugin_id}`:

```
GET /v1/organizations/plugins/{plugin_id}/versions
```

Among the Claude API's operations on Plugin versions, this one goes by the name List Plugin Versions.